# Design Note: Two Prompts in an AWS Code Evaluation

The prompt evaluation example in Claude Academy's "Building with the Claude API" course involves two separate prompts, matching the first two stages of a custom evaluation workflow for the Claude API. A prompt is written first, and test data is generated next to reveal how that prompt performs.

**The prompt being tested.** Its purpose is to help users with AWS use cases by returning Python code, a JSON configuration file or a regular expression. Success means the output arrives clean, in one of those formats, free of added explanations, headers and footers. The version 1 template, a Python f-string, mentions none of this and simply inserts the task:

```python
prompt = f"""
Please provide a solution to the following task:
{task}
"""
```

**The prompt that produces test data.** An evaluation dataset, the set of inputs fed to the tested prompt, could be written by hand. The course has Claude generate it instead, which calls for a second and more detailed prompt with four parts:

1. A statement of purpose: the dataset will evaluate prompts that generate Python, JSON or Regex for AWS-related tasks.
2. Example output inside a JSON code block, showing an array with `{"task": "Description of task"}` followed by `...additional`.
3. Two scope limits: tasks should be solvable with a single Python function, a single JSON object or a single regex, and should not require writing much code.
4. A count, given as "Please generate 3 objects."

The formats named in the generation prompt are the same three that the tested prompt must deliver. The expected result is three different test cases that cover Python functions, JSON configurations and regular expressions for AWS-specific tasks.